**Q: I'm reviewing a pull request that adds tools to our v1 TypeScript MCP server. What should I check on each registerTool call?**

The Node/TypeScript guide in Anthropic's mcp-builder skill, which covers v1 of the MCP TypeScript SDK, sets these requirements for tools registered with `registerTool`. Four fields must be provided explicitly: `title`, `description`, `inputSchema` and `annotations`. The `description` cannot come from JSDoc, since those comments are not automatically extracted. The `inputSchema` must be a Zod schema object, not a JSON schema, so flag any tool that passes a JSON schema there. Zod schemas are what the guide prescribes for runtime input validation and type safety. Last, confirm that all parameters and return values are typed explicitly.